**Q: Version upload returns 400, and the archive meets the upload requirements. What else should I check? Claude Enterprise Plugins API.**

`POST /v1/organizations/plugins/{plugin_id}/versions` has two further causes of a `400`.

First, look at the plugin's marketplace. If it is synchronized from Git, the API refuses the upload, because this endpoint adds versions only to organization-owned plugins in a `manual` marketplace. Make the change in the repository instead.

Second, compare names. The `name` in the uploaded manifest has to equal the plugin's `name`. For a plugin whose `name` is `sales-toolkit`, a manifest with any other value is rejected, and the fix is to correct the manifest `name` and upload again.